**Adding a safety net under an incremental transcript export**

*Our Compliance API poller for local sessions already overlaps its `updated_at.gte` windows. A teammate wants to keep stretching the overlap until we feel safe. What would you do?*

Schedule a periodic reconciliation pass instead; it is more thorough than a wider overlap. Reconciling means revisiting an older time window of local sessions (Claude Enterprise sessions on users' machines) and fetching those sessions or their transcripts again.

It works because of a difference between endpoints. The list's `updated_at` is only a lower bound and can briefly lag, whereas retrieving a session or calling `GET /v1/compliance/apps/sessions/local/{session_id}/messages` always reflects the latest retained call. Keep the regular overlap of a few minutes, and deduplicate sessions and messages on `id` so that repeated fetches add no duplicates.